# Briefing: status of the Long-Horizon Coding Agent Demo

**What it is.** The repository anthropics/riv2025-long-horizon-coding-agent-demo contains an autonomous agent system that takes GitHub issues as input and builds full-stack applications from them. It uses the Claude Agent SDK together with AWS Bedrock AgentCore.

**Why it exists.** The system was built for the AWS re:Invent 2025 demo.

**Maintenance.** The repository is archived and no longer maintained. Its code is provided as-is for reference. It will receive no further updates, bug fixes or security patches, and issues and pull requests will not be reviewed.

**Guidance for anyone adapting it.** The README says to "treat it as a starting point — not a production-ready template." It names three areas to review against your own threat model before deploying to any account that holds real workloads or data:

1. the IAM policies
2. the agent's command allowlist
3. the test-verification gates

**What it builds.** The default application is called Canopy. The system is not limited to that app, because the agent uses the `PROJECT_NAME` variable to find build plans and configure each project. A build plan is a BUILD_PLAN.md file holding the project specification.

**Recommended setup route.** The README recommends running `claude` inside the repository for an interactive guided setup. In that session Claude checks the prerequisites, helps create a BUILD_PLAN.md, deploys the infrastructure and triggers the agent, all conversationally.